**Q: How is Claude supposed to tell that an email and a chat message are about the same thing in the enterprise-search plugin?**

The knowledge-synthesis skill of Anthropic's enterprise-search plugin (repository anthropics/knowledge-work-plugins) lists five signals that results from different tools cover the same thing:

- The text is the same or very similar.
- The author or sender is the same.
- The timestamps fall within a short window, meaning the same day or adjacent days.
- Both refer to the same entity, such as a project name, a document or a decision.
- One result references another, with phrases like "per the email" or "see the doc".

The skill gives these signals because the same information often appears in several places, and it tells Claude to identify and merge such duplicates.